IronFlock Appliance is an optional plugin that can be added alongside the IronFlock plugin for Claude. It provides a direct connection to a local IronFlock installation. The main IronFlock plugin, listed in the Claude marketplace, connects Claude to IronFlock in the cloud with browser sign-in, so IronFlock Appliance is the addition for the local case.